The employer taxes line on the run sheet, the payroll summary produced by the payroll-prep skill in Anthropic's Small Business plugin, carries a figure only when the payroll provider supplies one. The skill's instruction to Claude is direct: "Never estimate the tax figure." Its stated reason concerns cash planning. An owner who plans cash around an estimated tax number is being misled by a number that looks precise.